After half an hour of back-and-forth, Carlos finally has an offer email in the right tone and slides in his company's branded layout. He dreads repeating those corrections for the next finalist and has started pasting them into a notes file.

Claude Cowork lets him keep that work as a skill of his own, which runs with his standards from then on. First he tells Claude his rules for the task, such as email tone and deck layout, which takes a few minutes of conversation. Then, in the same task, he prompts:

```
Make what we've done in this task so far into a skill called /offer-package.
```

One step remains. Carlos reviews the skill and saves it if Claude hasn't already done so. For later candidates, `/offer-package` carries his offer template, tone, and layout.